"Is human review switched off for this Workspace?" a product manager asks Tomás, who maintains the team's Terraform code. He looks at the `anthropic_beta_workspaces` data source in the public-beta Anthropic Terraform provider, which lists Workspaces. Each item has `inference_data_privacy.human_review`, the Workspace's human review setting, which concerns whether Anthropic's human review applies. Its read-only `type` string is either "disabled" or "enabled".

Tomás finds "disabled", but he does not answer with a plain yes. Human review is off only while two things hold together: the setting is `disabled`, and Anthropic's approval stands. The string tells him about the first condition, so he reports that review is off provided the approval still stands. He could read the value because `efs-2026-10-01` was in `betas`; Terraform doesn't read `inference_data_privacy` otherwise.